SPIRE-based Workload Identity Federation (WIF) with Anthropic works wherever SPIRE Agent runs, which covers Kubernetes pods, virtual machines and bare-metal hosts. SPIRE is the open-source reference implementation of SPIFFE, the CNCF workload identity standard. A Kubernetes cluster without SPIRE has a different route to the Claude API: WIF with Kubernetes, in which workloads authenticate using the cluster's native projected service-account tokens.